**Posting ultrareview findings as a pull request comment**

Ultrareview, the research preview cloud code review that Claude Code runs with `/code-review ultra`, can publish its finished findings on a pull request. The option needs Claude Code v2.1.227 or later and a PR hosted on `github.com`. Claude adds one plain comment, written from your own GitHub account, that closes with a "Generated by Claude Code" note. GitHub reviews and approvals are not involved, because the post is only a comment. When ultrareview covers a branch instead of a pull request, its findings appear in your Claude Code session and nowhere else.